# Specification: the dispatcher that runs after each threaded response

**Purpose.** Our hand-written loop calls the Claude Messages API over raw HTTP with message threads (beta, header `message-threads-2026-08-12`). A thread is a short-lived server-side copy of the conversation. A *create* request (`"thread": {"type": "create"}`) sends everything, and a *continue* request sends only what is new plus `previous_message_id`. The loop keeps its own `history` list, uses strict tools, and sends server-side `fallbacks` on the Claude API. The dispatcher inspects each finished response and picks the next request.

| Signal | Response goes in `history`? | Next request |
| --- | --- | --- |
| `stop_reason: "pause_turn"` | Yes | Continue from this `id` with `"messages": []` |
| `stop_reason: "refusal"` | Not carried forward | Create, with the triggering turn removed or reworded |
| `stop_reason: "schema_enforcement_failed"`, or the matching `error` event on a stream | No | Create, without the failed response |
| `fallback_message` entry in `usage.iterations` | Yes | Create, with the full conversation and the next message |

**Requirements**

1. The dispatcher must not accept new user input into a paused turn. The empty continue request goes first.
2. A refused thread is never continued.
3. A schema failure means the output never matched its schema, and the API might not have stored that response. The dispatcher acts on the signal immediately and does not probe with a continue request to see whether a 404 follows. Anyone porting this to the SDK's thread helper should know that the helper can keep such a response.
4. A thread keeps one model, so a reply written by a fallback model is not stored. The create request that follows includes that reply and retains the server-side fallback beta header.